**Q: I'm setting up Enterprise Frontier Safeguards. I assume I follow the same Claude Console steps for splitting customers into separate workspaces for zero data retention on Covered Models?**

That assumption is wrong. The separate-workspace procedure in the Claude Console, where a platform routes eligible customers' Covered Model traffic through its own workspace to offer zero data retention (ZDR), applies to Legacy ZDR. It does not apply to Enterprise Frontier Safeguards (EFS). The setup for EFS is described in Anthropic's developer docs, so use those instead. The workspace steps are for eligible platforms that offer ZDR on Covered Models to their customers under terms agreed with Anthropic.